An MCP server whose hostname offers nothing but IPv6 addresses, published as `AAAA` records, will fail to connect to claude.ai with the message "Couldn't reach the MCP server." Claude looks for an IPv4 address in public DNS and turns the connection down when no `A` record exists there. The reason is a limit of claude.ai connectors: they communicate over IPv4 only.